`content_sha256` is an attribute of each memory in the `items` of the `anthropic_beta_memories` data source in the Anthropic Terraform provider. It is the SHA-256 digest of the memory's UTF-8 `content` bytes, written as 64 lowercase hex characters, and it is always populated regardless of the `view` argument. The server applies no normalization, so a client can compute the same hash locally. That local hash serves for staleness checks and as the value for a `content_sha256` precondition on update.